Before switching on a new option for his engineers, an IT lead named Kwame wants to know who judges whether Claude's actions are risky and what information travels with that judgment. The option is Auto mode in Claude Desktop on 3P with Google Cloud's Agent Platform. In Auto mode, a safety check reviews Claude's actions and blocks the ones it judges risky. Sessions ask the model provider for that review, which in Kwame's deployment means Google Cloud's Agent Platform.

Each request that asks for the review also describes the session to the provider, with details such as folder paths and a user name. Kwame can therefore tell his team plainly that the provider sees those session details along with the request. The setting that makes the mode available is **Allow Auto mode** (`autoModeEnabled`).